A market research agent built on Claude Platform has to finish its competitor reports faster, so its developer shrank the token allowance for each run. Now some reports cover three competitors when eight were requested, and others end abruptly.

The allowance she shrank is a task budget: one pool of tokens shared by every request in the agent loop, which the model sees counting down. A budget that is too tight can make the model stop early or scale the task down, which matches both symptoms. It also counts tokens, so it limits elapsed seconds only indirectly.

She should raise the budget above what healthy reports need and check the eval. If seconds are the real concern because a user is waiting, the matching limits are a task timeout in her code and elapsed time shown to the model.